Renaming a field at a pet-insurance quoting service touches three projects: the API, the website and a schema package. The developer is also hoping to start with two and plug in the third later if the agent turns out to need it.

Claude Managed Agents supports several GitHub repositories in one session, with one `github_repository` entry in `resources` per repository. Adding one later is not possible, because repositories stay attached for the session's lifetime, and changing which ones are mounted requires a new session. All three should be listed up front, shown here in the Python SDK:

```python
token = os.environ["GITHUB_TOKEN"]
session = client.beta.sessions.create(
    agent=agent.id,
    environment_id=env_id,
    resources=[
        {"type": "github_repository", "url": "https://github.com/owner/api", "authorization_token": token},
        {"type": "github_repository", "url": "https://github.com/owner/web", "authorization_token": token},
        {"type": "github_repository", "url": "https://github.com/owner/schema", "authorization_token": token},
    ],
)
```

Each token must have access to its repository.